**Q: How did Jamf use Claude Cowork for engineer performance reviews?**

Jamf's engineering team built a Claude Cowork skill that turns its performance review spreadsheet into a guided self-evaluation conversation. As software engineer Nick Benyo explained to Anthropic, the spreadsheet covers seven areas across levels from Associate to Principal, and some competencies don't apply depending on a person's role. Engineers previously had to navigate all of that on their own, with limited guidance on what a good answer looks like. The skill opens by asking for the engineer's name, level and role type. It uses those answers to build a personalized checklist of the competencies that engineer needs to cover.